**Can I combine prompt caching with the Message Batches API? My hit rate looks inconsistent.**

You can use prompt caching in Message Batches API requests on Claude Platform, and uneven results are expected there. Prompt caching lets the API resume from a prompt prefix that it has already processed, and a cache hit means that a request read such a stored prefix.

In batches, those hits are provided on a best-effort basis. The reason is that batch requests are asynchronous: they can be processed concurrently and in any order. If you submit a batch of requests that all begin with the same long document, you have no guarantee that each one gets a hit on that shared prefix. The 1-hour cache can help improve your hits.